The Bundle repositories `update` call downgrades a GitHub repository from write to read-only when one request carries both lists with the repository moved. Since the lists can't overlap, any `owner/*` wildcard entry covering the repository must be replaced as well. Claude can still write to it in any channel where another Claude Tag Bundle grants write access. This Python SDK example, for the beta Claude Tag API (Claude Enterprise only), makes `acme/api` read-only:

```python
client = anthropic.Anthropic()

result = client.beta.organization.claude_tag.bundles.repositories.update(
    "capp_011CZkZjLP1cWxj5EtMmdgbq",
    repositories=["acme-labs/*", "acme/web"],
    read_only_repositories=["acme/api", "acme/docs"],
)
```